**Q: What should I actually say to Claude when I ask it to invent test cases for a prompt evaluation?**

The Python `generate_dataset()` function in the Claude Academy course "Claude with Google Cloud's Vertex AI" gives a model to follow. Its prompt states the purpose, shows the output format, limits the scope of tasks and fixes the count at 3:

````python
def generate_dataset():
    prompt = """
    Generate an evaluation dataset for a prompt evaluation. The dataset will be used to evaluate prompts 
    that generate Python, JSON, or Regex specifically for AWS-related tasks. Generate an array of objects, 
    each representing task that requires Python, JSON, or a Regex to complete.
    
    Example output:
    ```json
    [
        {
            "task": "Description of task",
        },
        ...additional
    ]
    ```
    
    * Focus on tasks that can be solved by writing a single Python function, a single JSON object, or a single regex
    * Focus on tasks that do not require writing much code
    
    Please generate 3 objects.
    """
````

The two bullet points steer Claude toward small tasks that one function, object or regex can solve.